House style at a library-software company discourages `public` fields. A developer there wrote a Java tool class for Claude that looks up books, kept its `isbn` field non-`public`, and added `@JsonPropertyDescription` to it, assuming that a description was the way to list it as a parameter.

The Anthropic Java SDK has a separate annotation for inclusion. `@JsonProperty` puts a non-`public` field or getter method into the generated JSON schema for the tool's parameters. `@JsonPropertyDescription`, despite its similar name, has another job: it attaches a detailed description to a tool parameter. The two can sit on the same member:

```java
@JsonClassDescription("Find a book in the catalogue")
static class FindBook {

    @JsonProperty
    @JsonPropertyDescription("The ISBN printed on the book")
    private String isbn;
}
```

The class is registered with `.addTool(FindBook.class)` on the beta `MessageCreateParams` builder, from `com.anthropic.models.beta.messages`.